**I assume the Secret Token on my Zoom chatbot is what I use to check that incoming webhooks are properly signed. Is that its job, and where do I get it?**

That's its job. The Team Chat setup guide in the Zoom plugin from Anthropic's `knowledge-work-plugins` repository says the webhook Secret Token is used to verify webhook signatures. You'll find it by navigating to Features → Team Chat Subscriptions → Secret Token in your Zoom app. This credential applies to the Chatbot API only; an app that uses just the Team Chat API for user-level messaging doesn't require it.